**Finding out why the prompt cache diverged between two requests**

A developer who wants to know why a Claude request's prompt cache diverged from an earlier request can ask the beta Messages API for an explanation. The new request points to the earlier one through `previous_message_id`, and the answer comes back in the response field `diagnostics.cache_miss_reason`. On the request side, `previous_message_id` is supplied inside the optional request-level body parameter named `diagnostics`, sent to `POST /v1/messages`.

```json
{"diagnostics": {"previous_message_id": "<id from the earlier call>"}}
```